**Planning columns for an inventory table**

Grace, a data analyst at a publishing house on Claude Enterprise, is designing a database table to hold plugin marketplace records. She wants to know what comes back from a lookup before she names her columns.

Get Plugin Marketplace (`GET /v1/organizations/plugin_marketplaces/{marketplace_id}`) in the Claude API's Plugins API returns a `BetaPluginMarketplace` object. Anthropic's example 200 response shows ten fields:

- `id`
- `created_at`
- `default_installation_preference`
- `last_sync_ended_at`
- `last_sync_read_sha`
- `name`
- `owner`
- `source`
- `sync_status`
- `type`

In that example, nine fields are strings and `owner` is a nested object, `{"type": "organization"}`. The values of `created_at` and `last_sync_ended_at` are timestamps such as `2026-03-14T09:26:53.589793Z`. Grace starts her table from these ten names and gives `owner` a column that can hold JSON.